A pottery-class booking platform has two automations sharing one broad role. The first maintains a record per student, and the second sets up and edits a separate area for each studio. The developer wants to split them.

Claude Platform on AWS maps the two jobs to different IAM actions in the `aws-external-anthropic` namespace. User profile writes:

```text
POST /v1/user_profiles                      CreateUserProfile
POST /v1/user_profiles/{id}                 UpdateUserProfile
POST /v1/user_profiles/{id}/enrollment_url  CreateUserProfileEnrollmentUrl
```

Workspace administration:

```text
POST /v1/organizations/workspaces       CreateWorkspace
GET  /v1/organizations/workspaces       ListWorkspaces
POST /v1/organizations/workspaces/{id}  UpdateWorkspace
```

The student automation gets the first set and the studio automation gets the second. The enrollment URL route has its own action, so `CreateUserProfile` does not cover it. CloudTrail classifies the user profile actions as Data events (data plane) and the workspace actions as Management events (control plane).